**Skill reference files over 100 lines**

Claude might preview a supporting file in an Agent Skill rather than read all of it. Once such a reference file exceeds 100 lines, its opening should list what the file covers, so that even a preview reveals every topic. From there Claude can go to one section or read the whole file. An API reference might begin its list like this:

```markdown
## Contents
- Authentication and setup
- Core methods (create, read, update, delete)
- Error handling patterns
```

That opening list is the file's table of contents.